**Pushed three commits to my Claude Code plugin. Users still have the old code. `plugin.json` says 1.0.0. Why?**

The unchanged string is the cause. With this in place, Claude Code sees the same version the users already have and leaves them on their cached copy:

```json
{ "version": "1.0.0" }
```

New commits don't reach anyone until that value changes. You have two workable habits: raise `version` every time you release, or omit it entirely so users follow your commits. That choice applies to every install except two kinds, a plugin loaded in place from a marketplace added from a local path and a plugin installed from a `command` source.